Create a Telemetry Destination on the Claude API can be called with curl as shown below. The command posts to `https://api.anthropic.com/v1/organizations/telemetry_destinations`, sets the JSON content type and `anthropic-version: 2026-10-21`, passes the API key as a Bearer token, and supplies the body with `-d`. It registers `https://gateway.example.com` as an OpenTelemetry collector covering all of the organization's workspaces; replace that URL with your own collector's base address.

```bash
curl https://api.anthropic.com/v1/organizations/telemetry_destinations \
    -H 'Content-Type: application/json' \
    -H 'anthropic-version: 2026-10-21' \
    -H "Authorization: Bearer $ANTHROPIC_API_KEY" \
    -d '{
          "endpoint_url": "https://gateway.example.com",
          "workspaces": {
            "type": "all"
          }
        }'
```